Priya writes a weekly gardening newsletter on beehiiv and spends Sunday evenings copying drafts and figures into a chat window so that Claude can comment on them. She wants Claude linked to the place where the newsletter lives.

The beehiiv connector does this. It is listed in the Claude marketplace on claude.com, and it links a user's beehiiv workspace to Claude. The listing states its purpose in one line: "Connect your beehiiv workspace to draft, design, analyze, and more." That covers both of her chores, the writing and the number reading.

To install it, Priya opens `https://claude.com/marketplace/plugins/beehiiv-connector` and selects the "Add to Claude" button, which opens in a new tab. According to the listing, Claude can then plug directly into her beehiiv workspace.